The repository skill scanner in Claude Managed Agents (beta, `anthropic_cloud` environments only) looks through a mounted GitHub repository at session start and announces skills to the agent. Its layout rule is strict: only `.claude/skills/<name>/SKILL.md` at the repository root is announced at that point. Three near misses are ignored: a bare `.claude/skills/SKILL.md` with no subdirectory, a doubly nested `.claude/skills/a/b/SKILL.md`, and a `skills/<name>/SKILL.md` that lacks the `.claude` parent.